Tidying his laptop, an economist wants the Claude Science desktop app gone but fears that a year of analyses will vanish with it. He also assumes he can reinstall it if he changes his mind.

The fear is unfounded. Uninstalling removes the application and keeps the data folder (`~/.claude-science` on macOS and Linux, `%USERPROFILE%\.claude-science` on Windows). Projects, artifacts, and conversation history stay on the computer until he deletes that folder. On Windows, `claude-science uninstall --purge` can also delete them, so he should leave out `--purge`.

The assumption about reinstalling is wrong. The app has closed, with standalone access ending December 16, 2026 (January 8, 2027 for Enterprise), and it's no longer offered for download, including to install it again. His saved work can be added to Claude at claude.ai/move-claude-science.